A contract developer is writing an access-cleanup job for a chain of climbing gyms whose booking chatbot runs on Claude. One name on the removal list holds the `admin` role in the gym's Claude Console organization, and the developer wonders whether that entry can be processed like the rest.

The Admin API can remove an organization admin in a Claude Console organization, but only when the request carries the right credential. In a few organizations, the request returns a 400 error with any credential, so swapping keys or tokens doesn't always resolve the failure.

The job should check the result of every removal request, because a failed one leaves the person's access in place. A 400 on an admin removal should be reported to a person as unfinished. In a Claude Enterprise organization, the API can't remove admins at all.